The `"summarized"` value of the thinking `display` setting has particular timing on Claude Opus 5.6 and Claude Sonnet 5.6. In a streamed Claude Messages API response, both models finish reasoning first and send the summary of that reasoning afterward. A client should therefore expect a pause before summary text appears. `thinking_delta` events, which carry a thinking block's text, may still arrive during the wait, but each one holds an empty string. The timing varies by model: on some Claude models, the summary streams while Claude thinks.